Priya writes onboarding notes for new support agents, and reaching for a button each time she wants to emphasize a word or mark a command slows her down. Claude Docs has text formatting shortcuts that keep her hands on the keyboard. On a Mac, Cmd+B makes text bold, Cmd+I makes it italic, and Cmd+U underlines it. For an outdated step she wants visibly crossed out, strikethrough is either Cmd+Shift+S or Cmd+Shift+X. For a command name that should look like code, she presses Cmd+E. Colleagues on Windows swap Cmd for Ctrl: Ctrl+B, Ctrl+I, Ctrl+U, Ctrl+Shift+S or Ctrl+Shift+X, and Ctrl+E.